**`Ctrl+W` in Claude Code ate my entire file path. I thought it was supposed to delete one word. Bug?**

That is the intended behavior. In the Claude Code prompt (v2.1.261 and later), `Ctrl+W` ignores punctuation and deletes back to the previous whitespace. A path like `src/utils/foo.ts` contains no spaces, so a single press removes all of it, and the same happens to a `--flag=value` argument.

Your path isn't lost, because `Ctrl+W` stores what it deletes and `Ctrl+Y` pastes it back. When you want to remove only the previous word, use `Option+Delete` on macOS or `Ctrl+Backspace` on Windows instead.